**If one Claude API request includes a PDF, a text file and some hand-chunked content, which citation format comes back?**

Potentially all three, within the same response. The format of each citation depends on the kind of document it points to:

| Document cited | Citation `type` | Location fields |
| --- | --- | --- |
| Plain text | `char_location` | `start_char_index`, `end_char_index` |
| PDF | `page_location` | `start_page_number`, `end_page_number` |
| Custom content | `content_block_location` | `start_block_index`, `end_block_index` |

Custom content is the name for your hand-chunked case, a document built from text blocks you supply. Have your code check `type` on every citation before reading its location fields, since one answer might cite characters in the text file and then a page in the PDF.